# Browser, Claude or nobody: who contacts each Tunnel OAuth address

An MCP tunnel lets Claude reach an MCP server inside a private network. In Claude Enterprise, **Tunnel OAuth configuration** is a connector setting that stores the OAuth URLs for such a server. It presumes that the authorization server (the identity provider) already has a route through the tunnel. The route's name plus the tunnel domain forms a tunnel hostname, which accepts connections only from Claude.

Five values go to an Owner: Issuer, Authorization endpoint, Token endpoint, an optional Registration endpoint, and Requested scopes. Endpoint paths such as `/oauth/token` are copied from the authorization server's metadata without changes. The host part depends on the caller.

**Nobody connects to the issuer.** This field holds the `https://` identifier that appears in the server's metadata and tokens. Claude only validates against it, so an internal value like `https://sso.example.corp:8443` is acceptable.

**Browsers open the authorization endpoint.** It is the `https://` sign-in URL, public or on the corporate network, with the host and port that members' browsers use, such as `https://sso.example.corp/authorize`. An address under `tunnel.anthropic.com` is not allowed here.

**Claude calls the token and registration endpoints.** Both are `https://` URLs on the route's tunnel hostname:

```text
https://auth.abc123.tunnel.anthropic.com/oauth/token
https://auth.abc123.tunnel.anthropic.com/oauth/register
```

The second is mandatory for dynamic client registration and must stay empty when you use your own OAuth client.

Either field can alternatively hold a public `https://` URL that Claude can reach, provided its scheme, host and port equal those of the authorization endpoint. No other origin is accepted, since these URLs receive the token exchange and the client credentials.